On-demand compaction, a beta feature of the Claude API, is the recommended way to shorten a long computer use history on models with preserved thinking. Pruning, meaning the removal of older screenshots, should be avoided on those models because it invalidates later thinking. Other models should have their older screenshots pruned. Every screenshot adds roughly 1,000–1,800 input tokens, and the history of a long agent loop has to be shortened before it reaches the API's limits on image count and request size.